Giving Claude access from Slack to a repository, a ticketing system, a data warehouse, or a custom tool is a job for an Owner or a Claude Tag admin. That person can apply the configuration narrowly to a single channel, to one workspace, or across all of Slack. The means of granting this reach in Claude Tag, offered on Team and Enterprise plans, are Claude Tag connectors, plugins, and skills.